# How to close a Claude Pro or Max account from a browser

A Claude account on the Pro or Max plan is closed in three stages: you save your data, you end the subscription, and then you delete the account. Account deletion is permanent. Once it is done, your conversations, projects, account information and other saved data are no longer accessible, and the account can't be recovered.

**Stage 1: Save what you want to keep.** Export your Claude data on web or desktop while the account still exists. Deleting the account removes your access to that data, so the export has to come first.

**Stage 2: End the subscription.**

1. Open your Billing settings and cancel the Pro or Max subscription.
2. Wait for the current subscription period to end.
3. Continue to the next stage after the subscription has lapsed.

**Stage 3: Delete the account at claude.ai.**

1. Go to claude.ai and find your initials or name in the lower left corner. Click there.
2. Choose "Settings." You can also go straight to Settings > Account.
3. Click "Delete account" and follow the prompts.

Stage 2 is specific to Pro and Max subscribers. Canceling a subscription and deleting an account are separate actions, so a subscriber who has canceled and wants the account gone still needs to complete Stage 3 once the paid period is over.